**Q: I hid a bunch of intermediate files in the Claude Science app to declutter, and none made it into Claude. Any way to get them across?**

Hidden files are skipped when you add work from the standalone Claude Science app to Claude, but you can include them as long as you still have access to the app:

1. Open the project's **Files**.
2. Select **Artifacts > Hidden**.
3. From each file's menu, choose **Unhide**.
4. Quit the app. Closing its window isn't enough.
5. Add your work to Claude again.

Without app access you can't take this route, and the hidden files stay on the computer or server where you used the app.